A privacy counsel at a museum network hands over the organization's rules on how staff may use AI and asks whether the assistant will skim them for the gist or take each line seriously.

Under the cold-start-interview skill of the ai-governance-legal plugin, part of Anthropic's claude-for-legal repository, Claude is told to extract every commitment and every prohibition from the AI or acceptable use policy. The reason is that these commitments and prohibitions bind every impact assessment and every vendor review the plugin drafts afterward. In particular, the impact assessment skill needs to check new AI use cases against the stated policy. The policy, whether internal or public-facing, is one of the seed documents the interview requests, and it can be given as a URL or a file. Everything the plugin produces from it remains a draft for attorney review.